After someone edits an AI agent's instructions and its output gets worse, a support team lead wants to know who changed what and how to undo it. ABC Legal, a U.S.-based legal document delivery company, arranged its Claude Managed Agents so that those questions have answers, as described in Anthropic's August 2026 customer story. Each agent's prompt, tool list, schedule, credentials and memory go into configuration files kept in a git repository alongside the company's software. Nothing about an agent changes except through a pull request, a proposed change to the repository, that someone approves. Because every edit passes through that step, each ABC Legal agent has version history, code review, rollback and an audit trail.